**What size of job is Claude Code meant for? Small fixes only?**

It covers both small and large jobs. According to Anthropic's Claude Code product page, Claude Code can handle routine work such as bug fixes and testing, and it can also take on larger jobs such as refactors and new features. Anthropic characterizes those larger jobs as long-running and asynchronous. The product page says Claude Code handles work that runs for hours or days, and that on multi-hour refactors and migrations it is designed to keep going when something breaks, checking with you when it needs a decision.